**Windows filenames can't contain `*` or `?`, so I'd guess srt just ignores a literal-marked path with one of those. Is that so, and is there anything else to know on Windows?**

Your guess is right. Anthropic Sandbox Runtime (srt) lets you write an entry as `{ "path": "/work/*.env", "literal": true }` to name a path and nothing else. On Windows, `*` and `?` cannot be part of a name, so a marked path that holds either one is skipped.

The other Windows exception concerns UNC patterns, meaning patterns on a network share. srt normally reads an entry with `*`, `?`, `[` or `]` as a pattern and also as a path when that name exists. A UNC pattern is read as a pattern only, because finding out what exists would mean asking the share.